Someone handing over labor and burden rates is told where they will be stored and who can read them. Claude explains four points as it asks: the rates go into the plant profile, that profile is readable by any person at the plant with access to the plugin's memory, customer quotes never carry the numbers, and IT can hold them in environment variables if the plant wants them kept out of the profile altogether. The wording comes from the commercial rates group of the `onboarding` skill in the Claude for Manufacturing plugin.